An agent built with the Claude API is a system in which Claude is given basic tools and formulates a plan to complete a task with them. Two of its benefits concern the unexpected. An agent can handle novel situations that weren't anticipated during development, and it can ask users for additional input when that input is needed.